The vendor-agreement-review skill, part of the commercial-legal plugin in Anthropic's claude-for-legal GitHub repository, holds that "the cap amount is the least important part of the cap." When Claude reviews a limitation-of-liability clause under this skill, it is told not to write a single "check liability cap against playbook" line item. The finding must instead state four dimensions explicitly: how direct and indirect or consequential damages are treated, the cap base (the fees the cap is measured against), the interaction between the cap and its carveouts, and the team's playbook position on each dimension.